**Q: If the other party gets acquired, I want that covered. I believe change of control is one of the things Anthropic's review-contract skill looks at, along with exit terms and where disputes get heard. Right?**

That is right. In the review-contract skill of the Legal Productivity Plugin, change of control is a key review point under assignment, together with consent requirements and exceptions. Exit terms fall under term and termination, where the points are duration, renewal, termination for convenience, termination for cause and wind-down. Where disputes are heard falls under governing law and dispute resolution, which covers jurisdiction, venue and arbitration vs. litigation. The skill has Claude assess each of these clauses against your organization's playbook, or against generic standards if no playbook is used.